**Q: We don't have a connector for procedure codes. I assume the anthropics/healthcare prior-auth skill just searches the open web for CPT codes in that case?**

It does use the web, but only a short list of sites. For CPT/HCPCS procedure code validation, the Prior Authorization Review Skill allows a custom MCP connector if one is available. Without one, it uses WebFetch on three resources: the CMS Physician Fee Schedule (primary, https://www.cms.gov/medicare/physician-fee-schedule/search), CMS NCCI Edits (secondary), and the NUCC Provider Taxonomy at https://taxonomy.nucc.org/ (reference). The skill's policy restricts both WebSearch and WebFetch to those listed official CMS/NUCC sites, so general web searching is not permitted.